Homeowners use a renovation planner to talk through a project with Claude over many months. The Claude API is stateless, so the app sends the full history with every request, and that history keeps growing. The developer's workaround deletes the oldest messages, which also throws away early decisions about budget and materials.

Compaction, a beta feature of the Claude API for long conversations, fits this problem. When a request's input tokens reach the compaction trigger, 150K by default, the API automatically summarizes the earlier context on the server. The app needs no summarizing code of its own.

The beta is available on Fable / Mythos 5/5.1/5.2, Opus 4.6+ and Sonnet 4.6+. The app keeps one duty: the API returns a `compaction` block, and that block must be passed back on later requests, so the app stores `response.content` in full.